Before handing a key to the contractor who is building its access-review spreadsheet, a book publisher's developer writes down what the key will expose. His note says "member names, roles and plugin lists", because he assumes an audit permission stops at configuration.

That note is incomplete. The key is an Enterprise Admin API key for Claude Enterprise, and the scope (permission) on it is `read:org_audit`, which includes every read endpoint of the Compliance API. Where the Compliance API is enabled, `read:org_audit` reads members' chats, files, projects, artifacts, and session transcripts. The publisher has the Compliance API on, so the contractor could read what editors wrote to Claude.

If the spreadsheet needs only people and roles, `read:members` is the narrower choice. It lists and looks up members and invites, and it reads roles and their permissions. The primary owner is the person who can select either scope.